**A machine with no metadata server and no SPIFFE**

Some hosts cannot issue an OIDC token because they have no identity provider such as a cloud VM metadata server or SPIFFE. Such a host can still run an MCP tunnel for Claude Platform, a research preview feature, but it has to use manual provisioning, the flow without programmatic access. Where an OIDC provider does exist, Anthropic recommends the other way of authenticating to the Tunnels API: programmatic access, which relies on Workload Identity Federation.